One solar installer generates forty proposals a day in a sales tool, and another generates four a month. Both pay the tool's maker the same flat subscription, and the maker absorbs all the Claude costs. The developer would prefer that each installer carry the cost of what it uses.

Linked billing, a feature of Claude Platform OAuth, does this. A customer pays for the Claude usage in the product through its own Claude organization. Someone with the Admin or Billing role at the installer approves the tool's OAuth app, and after the back end completes the code exchange, Anthropic can bill the installer's organization for requests made on its behalf. An installer qualifies only if its Claude organization pays Anthropic directly. Because Claude Platform OAuth is in beta, it might not be suitable for production use, and its behavior can change.